Code that parses an organization's Compliance Settings from the Claude API should expect up to three fields. One is the fixed marker `type: "compliance_settings"`. Another, `state`, reports whether the Compliance API is on and arrives as either `BetaComplianceSettingsStateEnabled` or `BetaComplianceSettingsStateDisabled`, the two variants of `BetaComplianceSettingsState`. The last, `access_transparency`, can be missing, so a parser has to tolerate its absence. Together they form the `BetaComplianceSettings` object, the return value of the beta endpoint `GET /v1/organizations/compliance_settings`.